Two history-trimming experiments on a game studio's localization-review agent show the same percentage of cached input, and the developer is ready to call them a tie.

Anthropic's long triage runs on Claude Sonnet 5 (August 19, 2026) show why that number can't settle it. The prune, which rewrites search results over 2,000 characters, and context editing, which clears tokens once the prompt passes a threshold, both had 85% of prompt tokens read from the prompt cache. Yet against no lever, the prune cost 39% less and context editing 4% more, under the 10% counted as no change. The share also varied within runs: with the prune, it was 89% on the first request after a task boundary and 81% on the other requests.

To pick a winner, the developer should compute each experiment's dollar cost per run from the responses' usage fields.